**Q: I wander off during long Claude Code jobs. Can it ping my desktop, or better yet my phone?**

Both are possible with the built-in `PushNotification` tool, and which one you get depends on the session. From a local session, it sends a desktop notification. It sends a phone push with Remote Control or in a cloud session, so use one of those if you want the alert on your phone. Your provider matters as well. By default, `PushNotification` isn't available in local sessions on Amazon Bedrock, Claude Platform on AWS, Google Cloud's Agent Platform, or Microsoft Foundry, so check which platform your local session runs on before relying on the alert.